**Q: Claude Code prints a warning at launch that prompt caching is disabled. Where did that come from?**

That warning was added in Claude Code 2.1.108 on April 14, 2026. It appears at startup when prompt caching has been disabled through one of the `DISABLE_PROMPT_CACHING*` environment variables, where the asterisk stands for any variable whose name begins with `DISABLE_PROMPT_CACHING`.

If you didn't mean to turn caching off, look through the environment that Claude Code starts in for a variable with that prefix and remove it. If you set the variable on purpose, the warning is simply reporting your own setting back to you.